**I'm working through Anthropic's Claude with Google Cloud's Vertex AI course and already have the semantic search system running. Will the BM25 one mean learning a whole new interface?**

No. The course's Python BM25 implementation, `BM25Index`, which does lexical (exact-term) search, provides the same API as the semantic search system. Both have an `add_document()` method and a `search()` method:

```python
store = BM25Index()

for chunk in chunks:
    store.add_document({"content": chunk})

results = store.search("What happened with INC-2023-Q4-011?", 3)
```

Because the two systems share these methods, they are easy to use together in a retrieval-augmented generation (RAG) pipeline. It is straightforward to query both in parallel and combine what they return into a single, more comprehensive result set.